An on-call engineer at a hosting provider watches a processor core stay pinned while the service checks arguments for one newly registered tool. The tool's definition turns out to be alternatives nested inside alternatives, many levels deep.

Model Context Protocol (MCP) proposal SEP-2106 (Final, created 2026-01-06) anticipates this. It allows JSON Schema 2020-12 composition keywords (`anyOf`, `oneOf`, `allOf`, `if`/`then`/`else`), which combine several subschemas, along with `$defs`. These make schemas expressive, but pathological combinations can be expensive to validate, and a malicious tool definition can act as a CPU denial-of-service vector against the validator.

Implementations SHOULD apply reasonable bounds. The proposal's examples are a maximum schema depth, a cap on the total number of subschemas, or a per-validation time budget. The engineer should add limits of this kind and keep validation on, because inputs and outputs MUST still be validated against declared schemas.